**Cleanup notes: retiring a shared Claude API key from a team repository**

Our team is dropping the shared key for local work, and each developer will sign in with the `ant` CLI through `ant auth login`. A search of the repository found credentials in three places.

**Finding 1: `ANTHROPIC_API_KEY` in local environment files.** Stopping the use of a key with the Claude SDK and CLI takes two steps. Unset `ANTHROPIC_API_KEY` everywhere the code runs, and then check which credential the CLI has picked up:

```bash
unset ANTHROPIC_API_KEY
ant auth status
```

**Finding 2: a script that passes a key to the SDK in code.** Unsetting the variable doesn't change this script. A credential handed to the Claude SDK in code ranks ahead of `ANTHROPIC_API_KEY`, so the script was already using its own key. We'll delete the argument, because a client created with no arguments finds the CLI's stored token on its own (in Java, with `fromEnv()`). We'll also look for `ANTHROPIC_AUTH_TOKEN`, since that variable has a place in the full credential precedence order.

**Finding 3: an Admin API key in the reporting job.** This key is outside the cleanup. An Admin API key serves the APIs that manage and report on an organization, such as the Admin API and the Compliance API. Someone suggested using it as a stopgap for scripts that send messages, but an Admin API key can't call Claude. Any script that must keep sending messages with a key needs a Developer API key.